# Questions and Answers on Setting Up the Bio-Research Plugin

**How is Anthropic's Bio-Research plugin installed?**
One command installs it from the anthropics/knowledge-work-plugins repository, and a second, `/start`, displays the available tools.

```bash
/install anthropics/knowledge-work-plugins bio-research
/start
```

**Do any components need a separate download?**
Two optional MCP servers do, and each binary is obtained from its GitHub releases. 10X Genomics txg-mcp provides cloud analysis data and workflows under the category placeholder `~~genomics platform`. ToolUniverse, a set of AI tools for scientific discovery from Harvard MIMS, goes under `~~tool database`.

**Which providers cover published research?**
The `~~literature` placeholder has three. Consensus does AI-powered search and synthesis of peer-reviewed research, deepsense.ai reaches bioRxiv and medRxiv preprints, and the U.S. National Library of Medicine searches biomedical literature and research articles. A separate placeholder, `~~journal access`, belongs to John Wiley & Sons, for access to academic research and publications.

**What is available for managing data, drawing figures and AI-based biology?**
Benchling is the lab data management platform (`~~lab platform`), and Sage Bionetworks handles collaborative research data management (`~~data repository`). BioRender creates scientific illustrations (`~~scientific illustration`). Owkin supplies AI for biology, covering histopathology and drug discovery (`~~AI research`).

**What if a placeholder is unfamiliar?**
The plugin's CONNECTORS.md file is the place to look for unfamiliar placeholders or to check which tools are connected.

**Does one license cover everything?**
No. Apache 2.0 applies to the plugin's skills. The MCP servers are provided by their respective authors, so the terms for any given server are in its individual documentation.